**Domain entry or credential: sorting newly created rules**

Adding a domain entry to a Claude Tag Bundle and adding a credential both record `ccr_agent_proxy_rule_created` in the Activity Feed, so the event name alone does not separate them. The difference is `injected_credential_id`: it is filled with the credential's `id` for a credential and left unset for a domain entry. An entry's own `id`, on that event and on `ccr_agent_proxy_rule_updated` and `ccr_agent_proxy_rule_deleted`, is found in `rule_id`. The Claude Tag API is an Enterprise-only beta.